A request that fits within the Claude API's size limit, or that refers to its images by URL or by a Files API `file_id`, may need rework before it moves to one Google Cloud offering. On that platform, every image has to be base64-encoded into the request body, and the permitted request size is smaller than on the Claude API. The platform with these vision restrictions is Claude Models on Google Cloud (Google managed).